Understanding how the views people express connect to how Claude is actually used can call for more than interview answers. For that purpose, Anthropic may pair a participant's answers with aggregated, privacy-preserving summaries of that person's Claude usage data, using automated methods that place related responses into groups. The answers come from Anthropic Interviewer, the survey tool on Anthropic's consumer Claude products, and these terms cover sessions finished on September 29, 2026 or later.